**`navigate` doubles as back, forward and reload**

`navigate` in the Claude API's browser use tool (`browser_toolset_20260801`) handles history as well as page loads; the toolset has no dedicated back, forward or reload members. Claude puts `"back"`, `"forward"` or `"reload"` in the `url` input:

```json
{ "url": "back" }
```

Anything else is an address. Your executor, the code that drives the browser, loads `http` and `https` only, adds `https://` when a scheme is missing, and answers any other scheme with an error result. The API doesn't filter URLs, so check schemes with a URL parser.